**Q: What can I actually do with MCP Server Cards, given there are no tools in them?**

SEP-2127 (created 2026-01-21) names four use cases that work without primitives, the Model Context Protocol's term for tools, resources and prompts:

- autoconfiguration
- domain-level discovery
- reduced-latency metadata retrieval
- registry integration

A Server Card is a static document that describes a remote MCP server's identity and connection details, and those details are enough for all four. The proposal leaves room for more: primitives can be added in a future revision, once the ecosystem has the right mechanisms to advertise them safely. The format as accepted omits them, so clients get tools, resources and prompts at runtime through `tools/list`, `resources/list` and `prompts/list`.